**Why `time -p make build` went from denied back to a prompt in Claude Code**

Commands such as `time -p make build` asked the user for permission again starting with Claude Code 2.1.273, released September 15, 2026; before that release they were being denied. The denials came from a change made in 2.1.268, which applied deny rules to Bash lines that Claude Code's permission checker is unable to analyze, `eval` and `env -C` among them. Release 2.1.273 undid that change, removing the Read and Edit deny rule check from those lines.